**Checking and ending a gateway account session in Claude Code**

Knowing which account a credential belongs to before it is stored was the point of a sign-in change on September 17, 2026. In Claude Code 2.1.275, a user signing in through a Claude apps gateway was asked to confirm the account first, in cases where the gateway names it. The command to see that account was `/status`. Signing out changed as well: on gateways that advertise token revocation, the session was also ended there when the user ran `/logout`.